Unsaved output disappears and in-progress work stops when a Claude Tag session is deleted while Claude is still working in it. Unpushed work on self-hosted runners is at risk of being lost too, while the files a session left on those runners aren't cleaned up, so removing them falls to the organization. These effects follow a call to the Compliance API's beta session delete endpoint, which Enterprise plan organizations can use once the API is enabled.